A newsroom's morning digest is assembled by an agent that runs on a timer. The engineer who set it up changed teams and lost her Google Cloud access last month, but the digest still arrives, and the editors now want it gone.

The digest is a scheduled deployment in Claude Managed Agents, a beta feature on Claude Models on Google Cloud (Anthropic managed), which is Anthropic's Claude API reached through a Google Cloud project. Access was verified when the deployment was created. Individual scheduled runs do not verify the creator's access again, so revoking her permissions had no effect on the schedule.

To stop the runs, the team has to change the deployment directly, by pausing, updating or archiving it. Any other deployments and sessions that the engineer created deserve a review for the same reason.